**I've heard bunq's Finn does things on your account without you asking. True?**

That isn't how Anthropic's bunq customer story describes it. Finn launched in 2023 as a conversational assistant that helps users search their finances and navigate the bunq app. bunq then went further and built a multi-agent system that can securely act on behalf of users, with a clear condition: it does so if they ask it to. When asked, that system can investigate issues, process documents and execute complex banking operations. So bunq's AI did move from answering questions to taking action, but acting for a user depends on the user's request.